**Viewing a remote machine's dev server in your local browser**

You're using Claude Desktop to run Claude Code over SSH on a cloud VM, a dev server is running on that VM, and you want to see it in the browser on your laptop. The server is on the remote machine and the browser is on yours. The way to open it during the SSH session is to forward the dev server's port to your computer.